**What `terraform destroy` archives or deletes among Anthropic organization resources**

`terraform destroy` treats these Anthropic Terraform provider resources as follows:

| Resource | Result |
| --- | --- |
| `anthropic_workspace` | Archived permanently, with its Developer API keys |
| `anthropic_service_account` | Archived permanently, with its service account keys |
| `anthropic_federation_issuer` | Archived permanently |
| `anthropic_federation_rule` | Archived permanently |
| `anthropic_telemetry_destination` | Deleted |

Where a resource has deletion protection and it's on, which is the default, destroy stops with an error and the listed result doesn't occur.